**Q: I maintain an integration built on the Claude Code SDK. Which releases added message IDs, user message replay, custom tools and partial streaming?**

Those features arrived over several Claude Code releases:

- **1.0.86** added UUID support for all SDK messages, plus `--replay-user-messages`, which replays user messages back to stdout.
- **1.0.94** added custom tools as callbacks.
- **1.0.109** added partial message streaming through the `--include-partial-messages` CLI flag.
- **2.0.5** added `SDKUserMessageReplay.isReplay` to prevent duplicate messages.

The SDK changed names partway through this list. Version 2.0.0 renamed the Claude Code SDK to the Claude Agent SDK, so the 2.0.5 addition came after the rename.